Three features share one hardcoded model name in a garden-center app: a planting advisor that answers open questions, a job that summarizes thousands of supplier sheets in production, and an instant positive-or-negative tag on customer reviews. The developer suspects that one model for everything is not the best use of the budget.

On the Claude API, the cost-aware approach is to match the model to the workload:

- The planting advisor gets Opus, `claude-opus-5-6`, which is the default for most tasks ($4.00 input, $20.00 output per 1M tokens).
- The supplier summaries get Sonnet, `claude-sonnet-5-6`, the choice for high-volume production workloads ($2.00/$10.00).
- The review tag gets Haiku, `claude-haiku-5-5`, which is only for simple, speed-critical tasks ($0.10/$0.50).

In the Python SDK, each feature sets its own `model` argument in `client.messages.create(...)`. A new feature that is neither high-volume nor simple and speed-critical starts on `claude-opus-5-6`.